# Worked example: one merchant deployment on Vertex AI and on Foundry

A team runs the merchant agent from Anthropic's `commerce-agents` repository on a Messages API runtime, with `enable_analysis` on. It starts from the repository defaults on the Anthropic API and lists what would change on GCP Vertex AI and on Microsoft Foundry.

| Setting | Anthropic API (default) | GCP Vertex AI | Microsoft Foundry |
|---|---|---|---|
| `client=` on the agent | default | `AsyncAnthropicVertex` | `AsyncAnthropicFoundry` |
| Merchant `model` | `claude-opus-5-5` | `claude-opus-5-5` | `claude-opus-5-5` |
| `memory_model` | `claude-haiku-4-5-20251001` | `claude-haiku-4-5@20251001` | `claude-haiku-4-5` |

The main model id stays the same in all three columns, as the shopping agent's default, `claude-sonnet-5-5`, also would. The memory model is the one that moves. Vertex writes dated snapshots with `@`, which turns the hyphen before `20251001` into `@`. Foundry expects the name of a deployment in the team's resource, and the values shown are Foundry's defaults, which match the dateless first-party ids. The runtimes take only the Claude version from an id, so these edits stay within the config, and the deployment guide asks that each id be confirmed against the platform's catalog.

Analysis separates the two platforms. Hosted code execution, enabled by `analysis_use_code_execution`, mounts the server tool `code_execution_20260120`. The Anthropic API serves that tool, and so does a Foundry deployment hosted on Anthropic. Vertex AI does not, and neither do AWS Bedrock and in-house gateways. On Vertex AI the team would use `MerchantBackend.execute_analysis_query`, which runs in its own infrastructure.